**Q: Our team reruns comps regularly. Should the layout stay frozen, or does Anthropic's skill expect it to change over time?**

The comps-analysis skill in Anthropic's financial-services repository expects change. In its words, "The best comp analyses evolve with each iteration." For a comparable company analysis that gets repeated, the skill gives three pieces of advice: save templates, learn from feedback, and refine the structure based on what decision-makers actually use. Its post-analysis review questions feed that process, asking among other things whether stakeholders wanted metrics that weren't included and what would make the analysis more useful next time.